**`CLAUDE_CODE_ENABLE_TODO_TOOLS`**

`CLAUDE_CODE_ENABLE_TODO_TOOLS`, set to `1`, makes Claude Code provide its task-tracking tools on every model. Without the variable, Claude Code offers them by default only on certain models. It requires Claude Code v2.1.233 or later. Which tools appear is a separate question: `CLAUDE_CODE_ENABLE_TASKS` still selects between the Task tools (`TaskCreate`, `TaskUpdate`, `TaskGet`, `TaskList`) and the legacy `TodoWrite` tool.

```bash
export CLAUDE_CODE_ENABLE_TODO_TOOLS=1
claude
```